Nikolai's monitoring job reads his organization's permitted network ranges from the Claude API, and on any failure it logs only the HTTP status. A bare "403" in the log doesn't tell the on-call engineer which problem occurred.

The Get IP Allowlist endpoint, `GET /v1/organizations/ip_allowlist`, puts a specific code in `error.details.error_code` of the response body, and the job should log that value. Three codes are defined: `organization_type_not_supported` with HTTP 400, `ip_not_in_allowed_range` with HTTP 403, and `sandbox_egress_restricted` with HTTP 403. Since two of them share status 403, only the code tells them apart. `ip_not_in_allowed_range` means the allowlist is enforced and the request came from an address outside it or from an unknown address. The general HTTP errors can also occur, so Nikolai keeps a fallback branch. The endpoint is in beta and requires `anthropic-beta: admin-ip-allowlist-2026-10-22`.